**Q: So I'm logging tool calls and they all look alike to me. How can I tell which ones Claude made itself and which came from a script it wrote?**

Check the caller type on each `tool_use` block. With programmatic tool calling (PTC), calls made by Claude's code in the code execution environment are labelled differently from calls the model makes itself. The Claude Cookbook PTC tutorial of November 24, 2025 did this with the Anthropic Python SDK:

```python
caller_type = block.caller["type"]
if caller_type == "code_execution_20250825":
    print(f"[PTC] Tool called from code execution environment: {tool_name}")
elif caller_type == "direct":
    print(f"[Direct] Tool called by model: {tool_name}")
```

In its run on `claude-sonnet-4-6`, all eight `get_expenses` calls had the type `code_execution_20250825`, so the loop logged them as programmatic. A value of `direct` would have meant the model called the tool itself.